**Troubleshooting logs, telemetry, and cost attribution for Claude apps gateway on AWS**

These entries apply to the example AWS deployment of Claude apps gateway, which relays Claude Code sessions to Amazon Bedrock from ECS Fargate or Amazon EKS.

**No audit events appear in CloudWatch on EKS.** Pod logs aren't sent to CloudWatch by default, and the audit trail is lost while nothing collects them. Install the Amazon CloudWatch Observability add-on with container log capture enabled, or deploy a Fluent Bit DaemonSet.

**You can't find the gateway's logs on ECS Fargate.** Look in the log group `/ecs/claude-gateway`. The gateway sends audit events and operational logs to stderr, and the `awslogs` driver delivers that stream there.

**Client usage data from Claude Code isn't arriving.** Client telemetry is off until `telemetry.forward_to` is configured along with `listen.public_url`. The destination should be an OpenTelemetry collector, for example the AWS Distro for OpenTelemetry (ADOT) collector, deployed as a separate internal service that the gateway reaches over `https://`. Check the collector's exporters too, since they decide whether data lands in Amazon CloudWatch, Amazon Managed Service for Prometheus, or another OTLP backend.

**The gateway can't reach STS after you enable `assume_role`.** This upstream setting, used for per-developer billing on gateways running Claude Code v2.1.281 or later, makes STS calls at request time. Give the private subnets a route to `sts.<region>.amazonaws.com` through a NAT gateway, or through an STS interface VPC endpoint that answers for that hostname. Normal volume is one call per hour for each active developer on each gateway replica.

**A developer in a pinned team is refused when starting a session.** When a policy limits a group to team-specific model ids, the default model is off limits to its members. They must launch Claude Code with their team's id, such as `--model platform-claude-opus-4-8`.